# How to keep prompts and redact model responses in the Claude Desktop on 3P export

Claude Desktop on third-party (3P) can send session activity to your own OpenTelemetry collector. The `otlpContentCapture` key lists which categories of content go with it, and listing `userPrompts` brings model responses along by default. On Claude Desktop 2.37337.1 or later, you can keep the prompts and drop the response text.

**1. Choose the categories.** List `userPrompts`, and make sure `rawApiBodies` (inference request and response bodies) is not in the array:

```json
{
  "otlpEndpoint": "https://otel-collector.example.com:4318",
  "otlpContentCapture": ["userPrompts"]
}
```

**2. Set the variable.** Give `OTEL_LOG_ASSISTANT_RESPONSES` the value `0` in the `env` block of Claude Code's own managed settings. It belongs in the highest-priority Claude Code managed settings on the device. A per-user Windows registry policy is the wrong place for it.

**3. Protect your existing policy.** New Claude Code managed settings can replace Claude Desktop's policy, and that includes the sandbox. Follow the documented procedure for adding a key to Claude Code managed settings.

**4. Check the collector.** The `assistant_response` events keep arriving, and each shows `<REDACTED>` where the text would be.

**5. Check a background agent.** Once an agent that Claude runs in the background is done, Claude Code hands its final response to the conversation in the form of a prompt. With the variable at `0`, the matching `user_prompt` event shows `<REDACTED>`, and so does the prompt's trace span if traces (a beta feature) are on. Versions before Claude Desktop 5.11492.5 can send that text to the collector in the event and on the span.

The variable doesn't redact every piece of text that Claude writes. Some still arrives in tool inputs, when `toolDetails` is listed, and in certain prompts.